**Q: We already built site allow and block lists for the Claude in Chrome extension. Do I need to recreate them for the browser inside Claude Desktop?**

There's nothing to recreate. The Browser pane in Claude Desktop's Code tab follows the same [site allowlist and blocklist controls](https://support.claude.com/en/articles/13065128-claude-in-chrome-admin-controls) as the Claude in Chrome extension, so lists your organization configured for the extension apply automatically.

One setting overrides the allowlist: with the `disableBrowserExternalNavigation` managed setting at `true`, the Browser pane blocks all external navigation, including to allowlisted sites.